Every oddity goes into a chat channel called "weird stuff" at a firm that sells a subtitle-translation service to film distributors. One week it is a settings update that won't go through, the next an option that nobody can locate, then a failed response with an unfamiliar number. The firm serves its distributors on Claude with Enterprise Frontier Safeguards (EFS), an Anthropic program that platforms offer to approved customers.

Anthropic publishes troubleshooting guidance for platforms in this position, and it covers exactly these three kinds of issue: refused changes, missing controls, and error codes. Sorting the channel's entries into those groups tells the engineers what to look up.

Some status readings have their own direct response. If a feature the firm relies on reads `inactive` and the firm didn't remove the customer's eligibility mark, it should ask its Anthropic account team.